**How do I stop approving the same tools every time my skill runs?**

*My Claude Code skill uses the same few tools on each run, and clicking through permission prompts is getting old. Can I approve them once and be done?*

List them in `allowed-tools`, an optional field in the skill's SKILL.md frontmatter. Claude can then use those tools without a permission prompt:

```yaml
allowed-tools: Read, Grep, Glob
```

This suits an Agent Skill that depends on the same handful of tools whenever it runs. The approval is temporary, though. It covers the rest of the turn that invoked the skill, and it clears as soon as you send your next message.